**First time using the preserved-thinking probe. How do I give it credentials?**

Set an environment variable. `drop_block_probe.py`, the script that tests whether edited history invalidates Claude's thinking blocks, calls `/v1/messages` and accepts either of two:

- `ANTHROPIC_API_KEY`, which goes out in the `x-api-key` header.
- `ANTHROPIC_AUTH_TOKEN`, which goes out as a bearer token.

If your shell has both, the token wins and the API key is not sent at all, so check for a leftover `ANTHROPIC_AUTH_TOKEN` when you mean to use a particular key. The probe works with the first-party API only, and the self-test should run on a test key, never against production traffic.